After swapping event loops, the developer of a bike-share rebalancing assistant found that his old van-dispatch and approval helpers no longer fit: both were plain `def` functions. The assistant runs on Claude Managed Agents (beta) with the Python SDK.

Both client patterns for custom tools rely on two developer-written functions. `call_tool(name, input)` executes the tool, and `approved_by_user(name, input)` asks a person. The simple streaming loop calls them synchronously. The reference custom tool loop, which uses `asyncio` and `AsyncAnthropic`, awaits them:

```python
approved = await approved_by_user(call.name, call.input)
text = await call_tool(call.name, call.input)
```

Each must be redeclared as a coroutine:

```python
async def call_tool(name, input): ...
async def approved_by_user(name, input): ...
```

The first returns the result text and the second whether the call was approved. The reference loop also needs Python 3.11 or later and `anthropic` 2.19.0 or later.